**Q: I assumed CodeRabbit was a small tool handling maybe a few thousand pull requests a month. Is that about the right scale?**

That estimate is far too low. According to Anthropic's case study on CodeRabbit, the AI code review platform processes millions of pull requests monthly with Claude. A pull request is a proposed code change submitted for review. The case study ties that volume to two things it enables: unified quality assurance and automated security checks. For CodeRabbit, unified quality assurance means combining linting, which is automated checking for programming style and errors, with security tools. The case study states the volume as "millions" per month without giving a more exact count.